A product designer saw Claude helping in the engineering pilot channel and invited it into her own team's Slack channel. It says nothing there, and when she mentions `@Claude`, she gets a notice that Claude is disabled in the channel rather than a reply.

Nothing is broken. Her organization has limited Claude Tag to chosen channels by turning off **Respond in all channels** on the **Slack** page and switching on individual channels. An invitation doesn't override that, so Claude stays silent in any other channel. In a Slack Connect channel, one shared with another company, Claude doesn't post the notice either.

To get her channel added, she asks an Owner or a Claude Tag admin to turn on **Enable Claude Tag in this channel** at the top of the **General** tab on the channel's page.